Finding a particular result after a variant-calling run means knowing which subfolder of `results/` holds it. Analysis-ready BAMs, named `*.recal.bam`, are in `preprocessing/recalibrated/`. Germline VCFs are in `variant_calling/haplotypecaller/`, and filtered somatic VCFs are in `variant_calling/mutect2/`. Annotated VCFs go to `annotation/snpeff/`. Two further folders, `variant_calling/strelka/` and `multiqc/`, complete the tree. Anthropic's Bio-Research plugin documents this layout for nf-core/sarek 3.7.1.